**With orchestration mode active, I assumed multiagent fan-out is saved for unusually hard problems. True?**

The default runs the other way. In Anthropic's orchestration mode example for the Claude API, the `Workflow` tool splits a task into subtasks for parallel agents, and its description sets this rule for as long as a system message confirms the mode is on: "Author and run a workflow for every substantive task by default, and lean toward verifying findings adversarially." Only two cases are left for solo work, conversational turns and trivial mechanical edits. Fan-out multiplies token usage, since one request can spawn many subagent conversations, so turn the mode on only for work that justifies the cost. The mode also depends on mid-conversation system messages, which your model and platform must support.